**Troubleshooting sensitivity label blocking when an item gets through**

Sensitivity label blocking (beta, Claude Enterprise plans) has three checks for a labeled file or email that wasn't blocked:

- Confirm that the exact Microsoft Purview label or sublabel is on the list.
- Wait a few minutes after applying a label, or 30 minutes after changing the list, then try again.
- Review the SharePoint and Purview settings, such as co-authoring for files with sensitivity labels, PDF support, and including emails in the label's scope.

The Microsoft 365 connector can't block a label that Microsoft doesn't report.